A weather-alert agent for a farming cooperative reaches outside services through the outbound-traffic gateway in its Kubernetes cluster. The team's release script builds and pushes images under the new version's tag, but the gateway image was pushed once by hand last spring and never added to the script.

That gap matters for self-hosted Claude Managed Agents. A Kubernetes deployment that uses the egress gateway has one more step in every upgrade: build the egress gateway's image and push it with the same tag as the new release's other images. The tag from the earlier push belongs to the earlier release and does not satisfy this.

The team adds the gateway build to the script and reuses the tag variable that its other images already share. The build and push happen while the old release is still running.